Whether someone relies on Figma's cloud server or on the Figma desktop app, there is a way to link their design files to Claude Code, because a single plugin works with both. That plugin appears in the Claude plugin marketplace on claude.com, where it is named Figma and described as a bridge between design and development.